**A failed job on a pull request from a fork**

When a pull request opened from a fork shows a failed security review job, the default setting may explain it. Anthropic's changelog of Nov 24, 2026 says that, by default, the job fails on pull requests from forks. The job in question belongs to the GitHub Action that the Claude Security plugin for Claude Code uses for its beta pull request review.